**Replacements for the two `20250514` models**

*Auditing an inherited service. It routes between `claude-sonnet-4-20250514` and `claude-opus-4-20250514` on the Claude API. What's the status of each, and what do they map to?*

Both are retired, on an identical timeline. Claude Sonnet 4 and Claude Opus 4 were deprecated together on April 14, 2026 and retired on June 15, 2026, so calls to either ID now fail on the Claude API.

Their recommended replacements are different:

| Retired model | ID | Replacement |
| --- | --- | --- |
| Claude Sonnet 4 | `claude-sonnet-4-20250514` | `claude-sonnet-5-5` |
| Claude Opus 4 | `claude-opus-4-20250514` | `claude-opus-4-8` |

Update the Sonnet route to Claude Sonnet 5.5 and the Opus route to Claude Opus 4.8.